A developer at a sports statistics startup notices that each run of his analysis assistant opens the same way: the assistant installs its data and charting libraries before touching any numbers. He wants those libraries ready from the start.

In Claude Managed Agents, Anthropic's hosted agent runtime, that belongs in the environment, a reusable container spec. Packages declared there are preinstalled in every session (a running agent instance), so the agent can begin analyzing instead of running pip install first. With the Anthropic Python SDK:

```python
env = client.beta.environments.create(
    name="match-stats-env",
    config={
        "type": "cloud",
        "networking": {"type": "unrestricted"},
        "packages": {
            "type": "packages",
            "pip": ["pandas", "plotly"],
        },
    },
)
```

He then passes `env.id` as `environment_id` when creating sessions. One setting needs attention before launch: `unrestricted` networking lets the agent reach anywhere on the internet, and production use should replace it with a host allowlist.